**Automation that stays out of the main context window**

Some Claude Code customization takes little room in the main conversation, because its configuration is never loaded there. The harness does the work instead: it either runs a handler directly, for the command, http and `mcp_tool` types, or issues model calls with their own separate windows, for the prompt and agent types. That design is why Anthropic, in "Steering Claude Code" (June 18, 2026), rated hooks as low in context cost.